Finding no contradicting evidence and leaving out the field for it are treated as separate cases in the claude-for-manufacturing plugin. An empty list lets `supplier-quote-request` continue in degraded form, saying that nothing contradicting the determination was found. A payload that omits the field altogether makes the skill block, since the omission means `root-cause-capa` did not follow its own ranking discipline. The field in question, in the supplier-caused flag contract, is `evidence_against`.